A solo financial advisor comes back from a first meeting with a couple who handed over a mix of account statements, a spreadsheet export and a few phone screenshots. She wants something usable out of the pile before they lose interest.

The `/prospect-intake` skill in Anthropic's Claude for Financial Advisors plugin, which runs in Claude Cowork, is written for this. It cleans and normalizes a new prospect's account files (statements, exports, screenshots) into one consolidated view. It then hands back three outputs. The first is a plain-English summary the prospect can read. The second is a detailed analyst handoff, from which the firm's analysts build the full proposal. The third is a friendly "what to expect" memo, meant to keep the prospect engaged while that work happens; it is offered as an email draft on the advisor's approval.